**Getting the final answer onto the screen in Jupyter**

A finance lecturer runs a Jupyter demo comparing two companies' annual reports. The cell prints HTTP log lines and intermediate questions and answers, but she wants just the overall answer, in text large enough for the back row.

Her notebook uses LlamaIndex's Python `SubQuestionQueryEngine`, which answers a multi-document query through sub-questions. The final answer text is in the `response` attribute of the object that `aquery` returns. The Claude Cookbook notebook "SubQuestionQueryEngine" (March 1, 2024, LLM `claude-opus-5-5`) reads `response.response` and renders it as 20-pixel HTML:

```python
import nest_asyncio
nest_asyncio.apply()
from IPython.display import HTML, display

response = await sub_question_query_engine.aquery("Compare the investments made by Uber and Lyft")
display(HTML(f'<p style="font-size:20px">{response.response}</p>'))
```

The `nest_asyncio` lines are necessary only in Jupyter, which already runs an event loop behind the scenes and would otherwise not allow a nested one.